**Will my business logic have to deal with MCP's protocol messages directly? I'd prefer not to scatter that through my app.**

No. In the Model Context Protocol (MCP), that work belongs to the MCP client, the component that links your application's server to MCP servers, which provide tools. The client takes care of exchanging messages with the MCP server and of the protocol details, so your application doesn't have to. Your code asks the client for the available tools or asks it to run one, and the client handles the server communication behind that. You concentrate on your application logic and still get access to external tools and data sources.